**Q: If my GitHub connection goes missing, does my Claude Code on the web routine get switched off right away? That's what happened to me once.**

That was the earlier behavior. In the Claude Code 2.1.274 release (September 17, 2026), Claude Code on the web changed routines to skip a run and retry for up to 72 hours when the owner's GitHub connection is missing, instead of switching the routine off at the first failed check.

A paused subscription is a separate case, and it needs action from you. The same release changed a routine's on-hold notice: when your subscription is paused, the notice tells you to turn the routine back on yourself rather than promising an automatic resume.